**Drift flagging in the client-review skill**

The `client-review` skill in the meeting-prep-agent plugin of Anthropic's anthropics/financial-services repository tells Claude to flag allocation drift, meaning the gap between current and target allocation, whenever it exceeds the rebalancing threshold in the client's Investment Policy Statement (IPS). According to the skill, that threshold is typically 3-5%. The instruction belongs to Step 3, Allocation Review.